Anthropic's customer-managed encryption keys (CMEK) apply going forward only. Your key, which wraps the data keys encrypting stored data, covers what is written after the moment it takes effect. Anything that already exists, such as prior chats, files, and sessions, continues to be held under Anthropic's key. No re-encryption of that older data takes place.